`client.Organization.Workspaces.RateLimits.List` is the Anthropic Go SDK method that lists the rate limits of one workspace. The caller supplies a context, the `workspaceID` string and a query of type `anthropic.OrganizationWorkspaceRateLimitListParams`. It maps to GET /v1/organizations/workspaces/{workspace_id}/rate_limits and returns `(*pagination.PageCursor[anthropic.WorkspaceRateLimit], error)`.

```go
client.Organization.Workspaces.RateLimits.List(ctx context.Context, workspaceID string, query anthropic.OrganizationWorkspaceRateLimitListParams) (*pagination.PageCursor[anthropic.WorkspaceRateLimit], error)
```